**Q: Vibe Prospecting only returns contact details like emails and phone numbers, right?**

No, it covers more than contact details. Vibe Prospecting, a B2B (business-to-business) data plugin in the Claude marketplace, lets users search any company or professional. Emails and phone numbers are two of the data types its listing names. The others are roles, growth signals, tech stack details, business events and website changes, and the listing closes that series with "and more." A search can therefore start from an organization or from an individual person, and the data on offer includes information such as the technology a business uses or changes to its website, alongside ways to reach someone.